**Server tools: got `pause_turn` with Resumable Messages enabled. How do I continue, and does the container matter?**

Resume it with its token. Under the Claude API's Resumable Messages beta (header `resumption-2026-10-08`), a `pause_turn` response carries `stop_details.resumption` and has no incomplete block. When it provides a token, send that on the resuming request:

```json
"resumption": { "type": "enabled", "token": "Er0BCkYIBxgC..." }
```

The API then runs each server tool call that has no result yet, apart from skipped calls.

The container does matter. If any response of the turn returned a `container` object, include the latest container ID on each resuming request, not just on the first one. These rules replace the server tool's ordinary steps for the same stop.